**We run a Claude Managed Agents session overnight from a TypeScript cron job while everyone is asleep. Can my stream loop just approve whatever pauses so the job finishes?**

No. With `permission_policy: { type: "auto" }`, a tool call can pause for approval, and your application's event-streaming loop is what answers it. When nobody is watching the run, as in your overnight job, the answer should be `deny`. Answering `allow` to every paused call is something you should never do, watched or unwatched.

The policy is set on the agent's toolset, for example:

```typescript
{
  type: "agent_toolset_20260401",
  default_config: { enabled: true, permission_policy: { type: "auto" } },
}
```

So keep the handler for paused calls in your loop, and have it respond `deny` on unattended runs.